The owner of a small fabrication shop has no CAD connection and typed his design options into a table by hand. He expects complaints about the missing model details. The claude-for-manufacturing plugin (GitHub repository anthropics/claude-plugins-official) allows for his case. Its variant manifest, the list of design variants that the `trade-study-report` skill compares, must be hand-authorable, so every CAD-specific field is optional. He can leave both of these header fields null:

```yaml
base_model: null
cad_backend: null
```

With both null, the contract treats the file as a valid hand-authored manifest, and `trade-study-report` handles it silently, with no comment. Required fields still apply, including `site` and `study_ref` in the header and `source_ref` on each row.